A clean slate on the Docker Compose development stack of self-hosted Claude Managed Agents takes two irreversible deletions in order: the database first, then the volumes with the sessions' files. Check the project name beforehand. A custom name has to be exported as `COMPOSE_PROJECT_NAME` and also substituted for the `cma-server` value after `project=` in the volume filter, or another stack's data may be deleted. The two commands are:

```bash
docker compose down --remove-orphans -v
docker volume rm $(docker volume ls -q --filter label=cma-server.project=cma-server)
```